An event-ticketing company wants to add a second Claude model to its support routing on Amazon Bedrock. Its main model is Claude Opus 5.6, which runs without a storage bucket because AWS confirmed that zero data retention is on for it. The developer's pull request simply copies the same bucket-free configuration for the new model.

A reviewer should hold that change. Under Enterprise Frontier Safeguards (EFS), in beta on Bedrock, the confirmation concerns Claude Opus 5.6 and shouldn't be assumed to cover any other model. Before using another model without the company's own Amazon S3 bucket, the team asks AWS.

The check matters because EFS is otherwise live only once the customer's bucket is connected. Until then, Bedrock keeps copies of prompts and responses in AWS-managed storage, which isn't EFS.